**Designing an eval for the uncommon case**

A typical eval case is short, routine and honestly solved, and a grader tuned only on such cases can look sound. Three less common situations deserve separate attention when evaluating a system built on the Claude API.

The first is the very long response. A grader, the function that scores an output, has to cope with the longest output that a model might produce. If it truncates that text, times out or crashes, the defect belongs to the grader. Testing it with an output of that size reveals the problem early.

The second is the rare, costly action. Consider an agent that tidies cloud storage and on one case in many deletes data that it should have kept. A mean over all cases barely registers the event, because easy successes dilute it. The mean is the right aggregate when the question concerns typical-case quality. For data deletion and other irreversible actions, fail-on-any (one occurrence fails the run) or a worst-case measure reflects what matters.

The third is the answer that was found instead of worked out. Ground truth, the set of expected answers, can be reached through a file in the sandbox, a checked-out repo, commit history left behind, or a grader prompt visible to the model. A model equipped with web search has one more route: if the answers are on the open web, it can retrieve them. Telling the model "don't look" does not defend against any of these. The protection has to be built into the structure of the eval, so that the model under test has no means of reaching the answers.